A developer running a code review bot for an online store wrote review instructions and filed them neatly at `.claude/skills/tools/code-review/SKILL.md`. The repository is mounted on the session, yet the agent never seems aware of the instructions.

The cause is the folder depth. Claude Managed Agents discovers repository skills, meaning skills stored in a repository mounted with the `github_repository` resource, at `.claude/skills/<skill-name>/`. That is exactly one directory level deep, at the repository root. These layouts are not discoverable:

- A bare `.claude/skills/SKILL.md` with no skill directory.
- Anything nested deeper, such as `.claude/skills/tools/code-review/SKILL.md`.
- A `skills/` directory outside `.claude`.

Moving the file to `.claude/skills/code-review/SKILL.md` puts it in a discoverable place. The scan runs once at session start, in cloud sandboxes only, so the developer commits the move and starts a new session.